**Changing which Plugins a Claude Tag Bundle holds**

Adding one Plugin to a Claude Tag Bundle means sending the complete desired list, because `plugin_ids` overwrites the list entirely. Newly added Plugins have to be available to the organization, but existing ones may always stay. Sending `plugin_ids` as null or as an empty list removes every Plugin, whereas a request without the field has no effect. The current identifiers can be read with Get Bundle Plugins (`GET`) and written with Update Bundle Plugins (`POST`), both at this beta organization API path:

```
/v1/organizations/claude_tag/bundles/{bundle_id}/plugins
```